An IT technician named Tomás is scripting the setup and removal of desk phones that connect to his company's Zoom account, and he wants to know which permissions his script should request. The granular scopes reference in the Zoom plugin (partner-built, in anthropics/knowledge-work-plugins) covers these under SIP Phone. For all four endpoints it lists only `:admin` and `:master` scopes, so Tomás will find no unsuffixed version to pick.

```
Enable SIP phone   sip_phone:write:sip_phone:admin        sip_phone:write:sip_phone:master
Update SIP phone   sip_phone:update:sip_phone:admin       sip_phone:update:sip_phone:master
List SIP phones    sip_phone:read:list_sip_phones:admin   sip_phone:read:list_sip_phones:master
Delete SIP phone   sip_phone:delete:sip_phone:admin       sip_phone:delete:sip_phone:master
```

Enabling a phone uses the `write` action. Listing is the one endpoint whose resource name differs: it is `list_sip_phones`, while the other three use `sip_phone`.